**The chatbot.md reference in the Zoom plugin**

`chatbot.md` is a reference file in the rest-api skill of the Zoom plugin, a partner-built Claude plugin in Anthropic's `knowledge-work-plugins` GitHub repository. The plugin helps with planning, building and debugging Zoom integrations. The file describes itself as the "Authoritative endpoint inventory for Chatbot" and states that it mirrors the official Zoom API Hub OpenAPI document for that product area. Its location in the repository is:

```
partner-built/zoom-plugin/skills/rest-api/references/chatbot.md
```